Halfway through connecting a shopping assistant to a paint retailer's services, a developer has four sticky notes on her monitor. How does the assistant know who the customer is? What about steps that must happen in sequence? How does a full cart reach the payment page? How do we represent one paint sold in several finishes and can sizes?

She is adapting Claude for commerce by hand. That is Anthropic's open-source blueprint for shopping and merchant agents, and its repository includes a backend guide for developers implementing the backend interface, the layer through which an agent reaches your systems. The guide walks through four topics that match her notes: identity and credentials, ordered flows, checkout hand-off, and products with options. On the payment question, the shopping agent fills the cart and hands off to the retailer's checkout, and no method on its interface places an order or moves money.